**On Windows I attach to a background Claude Code session, tap ← right away and get "Ambiguous ←". What does it want?**

It wants a second press. Attaching means entering a background session's full conversation, for example from its row in agent view, the research-preview screen opened with `claude agents`. Pressing `←` detaches you from it again.

Claude Code v2.1.218 added a Windows-specific check: a `←` pressed within about half a second of attaching shows this message and does not detach yet.

```
Ambiguous ←, press again to detach
```

Press `←` once more and Claude Code detaches. The check is tied to Windows and to that brief window just after attaching.